**When a string comes back as a block**

Content that was sent as a plain string may reload from a database as a block, a number may be reformatted, a key may be coerced, or spacing inside a text may shift. Changes like these can break preserved thinking, the Claude API check on Opus 5.5+, Sonnet 5.5+ and Claude Haiku 5.5, among others, that requires history to match what produced each thinking block. Replaying the stored wire bytes avoids them. Their usual origin is history rebuilt from a domain model: ORM objects, dataclasses or a "normalize" step.